Line numbers from a markdown conversion of a Word document do not correspond to the structure of the underlying XML, so they are the wrong way to point at an edit. Usable anchors include a heading number like "Article IV", a paragraph identifier where numbering exists, a grep pattern with unique nearby text, or a structural position like "signature block". Claude receives this guidance on locating tracked changes from the docx skill bundled with the resume-generator demo in the anthropics/claude-agent-sdk-demos repository.